**How often an agent loop may append a reminder**

An agent loop can be written to attach a reminder each time it returns tool output. On the Claude API, a turn-scoped system message (`clear_at: "next_user_message"`, beta) or a text block following the `tool_result` blocks does this without editing history, so replayed `thinking` blocks still pass the preserved thinking prefix check. Frequency is a separate matter that depends on the model. Whichever form is chosen, it should not be sent after every tool result when the model is Claude Sonnet 5.5.